The steroid receptor study is the second historical example cited by the Adversity Response Planning skill in Anthropic's Bio-Research plugin. In the skill's telling, the plan was to identify the one receptor for a steroid, but the steroid bound multiple receptors at different affinities. The question was then reframed: how does a finite receptor pool sense infinite lipids? The result was a combinatorial sensing model, likened to piano chords, which the skill calls more interesting than "receptor X binds steroid Y".